Token Weather is a Claude Code mod that draws its context forecast through the `ui.render` hook with `{component: "AbovePrompt"}`, the band above the prompt. Its README warns that there is one such band per session. If another plugin also draws `AbovePrompt`, that plugin and Token Weather compete for the same band. The mod is one of those shared in the anthropics/claude-code-playground repository.